What an agent sees as memory files in a self-hosted Claude Managed Agents sandbox, where tools run on your own infrastructure, is a downloaded working copy that gets synchronized with the store Anthropic holds. The live FUSE mount that Anthropic provides belongs to cloud sessions. On your side, the download and sync are done by the SDK worker, which must come from the Python, TypeScript or Go SDK: either `EnvironmentWorker` itself or its `handle_item()` (Python), `handleItem()` (TypeScript) or `HandleItem()` (Go) method. Neither Claude Models on Google Cloud (Anthropic managed) nor Claude Platform on AWS offers this.